**A conversation about a 400 from Amazon Bedrock**

Two engineers were debugging an agent that calls Claude Sonnet 5.6 on Amazon Bedrock with strict tools, meaning tools with `strict: true` whose inputs are held to a schema.

"We got a 400, so our request must be malformed," said the first.

Her colleague disagreed. He explained that Bedrock uses a 400 to report output from Claude Sonnet 5.6 or Claude Opus 5.6 that never matched the schema, where the Claude API would send a 200 with `stop_reason: "schema_enforcement_failed"`. On a Bedrock stream the signal is an `error` event. In that case the request is valid, and the code should discard the output and proceed as it would for that stop reason.

"Could any of the tool calls have run already?" she asked.

He said it depended on the code path. A stream helper's final message can end in a `tool_use` block with incomplete input, and older SDK tool runners (beta) can execute it. Their loop should wait for `message_stop` and then run tools only when `stop_reason` is `tool_use`.

"Then we update the SDK and we're finished."

"Updating is needed, but it leaves some routes open," he answered. In current releases, `generate_tool_call_response()` / `generateToolResponse()` still runs the incomplete call. Adding that turn with `pushMessages()` or `setMessagesParams()` does the same. He also pointed to `run_tools_eagerly` / `runToolsEagerly`, under which a complete call can run ahead of the stop.

They updated the SDK, added the `stop_reason` check, and went through the agent's code for each of those names.